Two runs of each test, on both the pull request's code and the earlier code, come before any bug counts as proven. The failing tests are written by a fresh session, the recipe's code executes them, and the verdict comes from a coded rule rather than from an agent. This is the proof step of `pr_review_crew`, the Claude Agent SDK code review recipe in anthropics/claude-cookbooks.